# How to Prepare a Discord Bot for the Claude Code Discord Plugin

The Discord plugin for Claude Code needs a bot to connect to. These steps cover the preparation that comes before installing the plugin.

**Install Bun.** The plugin's MCP server, the component that forwards the bot's messages to Claude, runs on Bun. Install it with `curl -fsSL https://bun.sh/install | bash`.

**Create the application and bot.** In the Discord Developer Portal, click **New Application** and name it. Open **Bot** in the sidebar and give the bot a username.

**Enable Message Content Intent.** Scroll down to **Privileged Gateway Intents** and turn on **Message Content Intent**. If it stays off, messages reach the bot with empty content.

**Generate the token.** On the same **Bot** page, scroll up to **Token** and press **Reset Token**. Copy the value and keep it for the plugin's configuration step, because it is shown only once.

**Invite the bot to a server.** Discord won't let you DM a bot unless the two of you share a server. Go to **OAuth2** → **URL Generator**, select the `bot` scope, and enable these **Bot Permissions**:

- View Channels
- Send Messages
- Send Messages in Threads
- Read Message History
- Attach Files
- Add Reactions

Set the integration type to **Guild Install**, copy the **Generated URL**, open it, and add the bot to any server you're in.

For DM-only use, technically none of these permissions is needed. Enabling them now saves a trip back when you want guild channels later.